**Writing the merge prompt for meta-summarization with Claude**

*I've summarized each chunk of a long lease. How should I prompt Claude to combine them in a consistent format?*

Anthropic's legal summarization example, which defaults to `claude-opus-5-6`, joins the chunk summaries inside `<chunked_summaries>` tags and repeats the details to extract. It requests bullet points under an XML header per section, "Not specified" for anything not explicitly stated, and no preamble. In this abridged Python version, `chunk_summaries` lists your per-chunk results and `details_to_extract_str` holds the newline-joined details:

```python
final_summary_prompt = f"""
Combine the following summaries of the document from different truthful sources into a coherent overall summary:

<chunked_summaries>
{"".join(chunk_summaries)}
</chunked_summaries>

Focus on these key aspects:
{details_to_extract_str}

Provide the summary in bullet points nested within the XML header for each section. For example:

<parties involved>
- Sublessor: [Name]
// Add more details as needed
</parties involved>

If any information is not explicitly stated in the document, note it as "Not specified". Do not preamble.
"""
```

The call's system prompt is "You are a legal expert that summarizes notes on one document."